**Q: For our support macro: is it accurate to tell first-time customers that "Continue without a limit" means unlimited spend for our app?**

No, that wording would mislead them. On the Linked billing approval page (a beta feature of Claude Platform OAuth), **Continue without a limit** simply saves no new spend cap, the monthly dollar limit on what your app can bill the customer. What applies next depends on their history. A cap that they saved for your app earlier, $200 for example, stays in force. If they never saved one, as with a first-time customer, their default cap applies. All of this describes a live app; until your app is live, separate rules for caps while testing govern instead.